Every Friday, the developer of a hotel chain's housekeeping-schedule assistant is asked for a spending number. So far he has tallied tokens in a homemade log and multiplied by list prices. The assistant runs on Claude in Microsoft Foundry.

The place to see costs for Claude in Microsoft Foundry is Azure Cost Management. It shows aggregated Claude Consumption Units (CCUs), the unit in which the Azure Marketplace bills Claude usage. Each CCU is $0.01 USD, so a reading of 6,800 CCUs means $68 of fees. Any negotiated discount is already reflected in the count, and tax isn't included, because metering is pre-tax.

Since the figure is an aggregate, it answers the Friday question about total spend. Anthropic reports CCU quantities to the Azure Marketplace hourly, and invoices arrive monthly.